**`UserProfileExternalUserEntityType` (Claude API, User Profiles)**

`UserProfileExternalUserEntityType` says what kind of entity a user profile represents. In the Claude API, a platform creates a user profile to register an end customer that it serves, so that requests can name who they are for. The entity type is given as the platform states it and takes one of four values:

```
UserProfileExternalUserEntityType = "individual" or "business" or "non_profit" or "government"
```